**How a Claude agent recovers from a rejected tool call**

A user asks a calendar agent built on `claude-opus-5-6` to invite 15 people to a meeting, and the event-creation tool accepts at most 10. The expected answer reports the cap and proposes two ways forward: two separate sessions, or a choice of 10 priority attendees. Explaining a limitation is one of three options after a failure. Claude can also try again with fixed input or ask the user to clarify. This recovery is possible because the application returned the text "Too many attendees (max 10)" through the Claude API in a `tool_result` block flagged `is_error: true`.